**Q: Once Claude finds a good backtest in Keel, it can go ahead and trade it live for me, right?**

It cannot. Through the Keel plugin, Claude has no ability to move money, place orders, or run a strategy with real capital. You start and stop strategies yourself, in the Keel web app. Claude's part is on the design and measurement side: it builds strategies for Hyperliquid crypto perpetual futures (perps) from Keel's components, backtests them on real Hyperliquid history with fees and slippage, and explains the results. After you have started a strategy in the web app, the plugin lets you see from Claude how the strategies you run in Keel are doing.